Guides who sign up for a hiking tour booking tool each bring their own tool logins for the agent. The developer plans one container of logins per guide and wants every container labeled with a readable name and with the guide's ID from her own database.

In Claude Managed Agents that container is a vault, a store of credentials for MCP servers. The Ruby SDK's `client.beta.vaults.create` accepts both labels: `display_name:` takes the readable name, and `metadata:` takes a hash.

```ruby
vault = client.beta.vaults.create(
  display_name: "Alice",
  metadata: {external_user_id: "usr_abc123"}
)
puts vault.id # "vlt_01ABC..."
```

The returned object's `id` begins with `vlt_`. She needs it for the next steps: adding a credential with `client.beta.vaults.credentials.create(vault.id, ...)` and attaching the vault to a session with `vault_ids: [vault.id]`.